In memory tool requests on the Claude API, `/memories` acts as a prefix. The developer's handler, the application code that executes requests from Claude 4 and later models, maps that prefix onto real storage. A per-user directory is one possible target, and keys in a database are another. The mapping carries a security duty: all memory operations must be restricted to the `/memories` directory, and the handler must reject any path outside it. This safeguard is known as path traversal protection.